**Reviewing a Plugin's version history**

A Plugin's history is available from the Claude API at `GET /v1/organizations/plugins/{plugin_id}/versions`, ordered so that the most recent version leads. To fetch only one entry, identified by its ID, or to fetch the newest version, use `GET /v1/organizations/plugins/{plugin_id}/versions/{version}`. The beta Organization reference names the first call List Plugin Versions and the second Get Plugin Version.